Upgrading the Anthropic TypeScript or PHP SDK from a pre-1.0 release can expose a bad profile name that went unnoticed. Before 1.0, both of those SDKs skip a named profile (a saved Claude API login from `ant auth login`) when it doesn't exist. Current Anthropic SDKs stop with an error in that situation and do not move on to another credential. The setting to check for a wrong or deleted name is the `ANTHROPIC_PROFILE` environment variable.